An application that runs too slowly or costs too much on Claude Platform does not always need a different Claude model. Adjusting the balance between intelligence on one side and speed and cost on the other is frequently the more effective move, and the control for it is the effort parameter. Several Claude models support effort. A developer sets the model's recommended effort level first and lets evaluation results guide any changes.